A backend developer on the Max plan spends the afternoon coding with Claude Code in his terminal, then opens a Claude chat to write release notes. He assumed that the terminal and the chat had separate allowances, and he wonders whether paying to go past the limit must be arranged twice.

On paid Claude plans (Pro, Max, and Ultra), combined usage across Claude conversations and Claude Code counts toward the plan's limits. Usage credits, which let a subscriber continue at standard API rates after an included limit is fully used, likewise apply to both Claude conversations and Claude Code terminal usage. He enables them with the toggle in Settings > Usage and buys credits. The monthly API credits included with Max and Ultra are separate and don't apply to usage credits in Claude, Claude Code, or Claude Cowork.